**Should a federation rule for a Cloud Run worker pin the numeric ID or the address? Picking one feels cleaner.**

Pin both. For a Google Cloud workload calling the Claude API through Workload Identity Federation, the rule should match on two claims of the Google token. `email` is the human-readable service account address, and `sub` is that account's opaque numeric unique ID. The `match` part of the rule looks like this:

```json
"match": {
  "audience": "https://api.anthropic.com",
  "claims": {
    "sub": "104892101234567890123",
    "email": "inference-worker@my-project.iam.gserviceaccount.com"
  }
}
```

Google never reuses the `sub` value, so including it protects the rule if someone deletes the service account and later creates a new one with the same email. Request the token with `format=full` so that `email` is present.